**Q: I maintain a third-party plugin marketplace for Claude Code. I edited a plugin's listing, but people who already installed it don't see the change. Shouldn't listing edits flow through automatically?**

Most of them don't since Claude Code 2.1.340. That release, dated December 8, 2026, changed plugins from third-party marketplaces so that most edits to a plugin's marketplace listing reach users only with a new version or a reinstall. To get your edit out, publish a new version of the plugin or have users reinstall it. The change covered most listing edits rather than all of them, and it applied to third-party marketplaces.